**To keep my script simple, I planned to put `read:compliance_user_data` on the same key that tags our claude.ai projects. It only lists projects, right?**

No, the scope reaches much further than a project list. Any key that carries the Compliance API's `read:compliance_user_data` scope can read every chat, every file, and every project in your organization.

For that reason, use two keys. One key has `read:compliance_user_data` and calls List projects in the Compliance API to collect project IDs from the `id` field. The other key sets tags through the beta project tag endpoints and doesn't have that scope. Your script can pass the IDs from the first step to the second.